Checking a campaign's status, the channels it uses or the date it launched is possible from within Claude for people who run their campaigns in FINNY. The list they get is ordered with the most recent campaigns at the top, and a search by campaign name is available as well. These abilities come from the FINNY connector in the Claude marketplace, which responds to requests made in plain language.